# Environment Variables for a Zoom Team Chat App

Anthropic's knowledge-work-plugins repository on GitHub includes a partner-built Zoom plugin, a Claude plugin for planning, building and debugging Zoom integrations. Its team-chat skill carries a reference file, `environment-variables.md`, that sets out which configuration values a Zoom Team Chat app uses. The file sorts them into two groups: standard keys for a `.env` file (a file of name-and-value settings) and values marked as runtime-only.

The standard group has six keys:

```
ZOOM_CLIENT_ID
ZOOM_CLIENT_SECRET
ZOOM_REDIRECT_URI
ZOOM_BOT_JID
ZOOM_SECRET_TOKEN
ZOOM_VERIFICATION_TOKEN
```

Only the first two are marked "Yes" in the reference's Required column. `ZOOM_CLIENT_ID` holds the Team Chat app's OAuth identity, OAuth being the authorization scheme through which the app obtains tokens. Its partner, `ZOOM_CLIENT_SECRET`, is used for the OAuth token exchange. A developer finds both in one place: Zoom Marketplace, under the Team Chat app, in App Credentials. The other four keys carry a condition or a qualifier in that column in place of a plain "Yes".

The second group is shorter and sits under its own heading, "Runtime-only values":

```
ZOOM_ACCESS_TOKEN
ZOOM_REFRESH_TOKEN
```

These two names do not appear in the table of standard `.env` keys. Counting both groups, the Zoom plugin's Team Chat reference names eight variables: two required credentials, four further standard keys, and two runtime-only tokens.